**Clarity for Claude, evidence for the developer**

A good report about unparseable streamed tool input serves two readers. Claude needs an unmistakable signal that the JSON was invalid, and whoever debugs the failure needs the exact text that arrived. Nothing in the Claude Messages API forces a tool result's `content` to be JSON, so the format is a choice. For fine-grained tool streaming, a JSON object with one key that holds the raw string meets both needs, except for a strict tool call whose block stays open, which gets omitted from the next request. That object is the `INVALID_JSON` wrapper.